During a product demo week, a smart-home company wants nobody on the voice-routine team to alter its monitoring exports on Claude Platform on AWS. A developer proposes denying anything that starts with create, update, or delete.

That approach leaves a gap for telemetry destinations. A policy that denies `aws-external-anthropic:Create*`, `Update*`, or `Delete*` still allows workspaces to be added to and removed from a destination. Blocking every write route under `/v1/organizations/telemetry_destinations` takes six named IAM actions:

```json
{
  "Effect": "Deny",
  "Action": [
    "aws-external-anthropic:CreateAccountTelemetryDestination",
    "aws-external-anthropic:UpdateAccountTelemetryDestination",
    "aws-external-anthropic:DeleteAccountTelemetryDestination",
    "aws-external-anthropic:TestAccountTelemetryDestination",
    "aws-external-anthropic:AddTelemetryDestinationWorkspace",
    "aws-external-anthropic:RemoveTelemetryDestinationWorkspace"
  ],
  "Resource": "*"
}
```

The first four are account-scoped, so a workspace ARN on them has no effect and the statement uses `Resource: "*"`. The read actions for destinations are not named, so this statement leaves them alone.